While reviewing a pull request at a board-game publisher, a teammate spots a secret pasted into a public repository. It belongs to the link between Claude and the company's print-run database. The developer would like to finish a planned upgrade of that link first and clean up afterward.

The order should be reversed. When a credential of an MCP tunnel in Claude Enterprise has leaked, responding to the leak comes before anything else. Tunnel credentials include the connect token, the server certificate and the certificate authority (CA). Renewal checks, expiry reminders and configuration changes all wait until the leak is handled.

An older tunnel gets no exception. Even on a research preview tunnel, whose owners would normally begin by reviewing the upgrade from research preview, the leak response goes first. The publisher's developer postpones the upgrade and deals with the exposed credential.